"Effort cannot change when thinking is disabled on this model" is part of a 400 `invalid_request_error` that the Claude API returns during a conversation. Its cause is a per-message effort change, meaning an effort setting made partway through the messages, that selects a level other than the one already in effect while thinking is off. The word "disabled" here includes `"between_tools"` on Claude Sonnet 5.5. Removing the per-message change resolves the error. So does adaptive thinking, which a request gets by leaving out `thinking` or sending `{"type": "adaptive"}`.